**Review feedback, failing checks and merge conflicts**

A GitHub pull request can be held up by reviewer comments that need code changes, by checks that fail, or by a merge conflict. Claude's feature for these three situations is PR Steward. After it has been turned on for a repository, it responds to review feedback with commits pushed to the pull request, and it tries to repair the failing checks and clear the conflicts. One repository can be set for automatic starts while another starts it only on request.